**First time using Claude on Microsoft Foundry. Does it matter who hosts it if I want the little notes between tool calls?**

Yes, hosting changes which models you can use. Those notes are called progress updates, a beta on the Messages API that you display by setting `thinking.display` to `"updates"` and sending the `thinking-display-updates-2026-08-18` beta.

Microsoft Foundry (hosted on Azure) lists just three models for it: Claude Opus 5.5, Claude Sonnet 5.6 and Claude Sonnet 5.5. Microsoft Foundry (hosted on Anthropic) lists nine, namely those three plus Claude Fable 5.2, Claude Mythos 5.2, Claude Fable 5.1, Claude Mythos 5.1, Claude Fable 5 and Claude Opus 5.6. If you plan to use Claude Opus 5.6 or any Fable or Mythos model, only the Anthropic-hosted option lists it.